A platform engineer finds pass-or-fail too coarse for her Claude Code automation. Sometimes she wants to refuse an action and tell Claude why, and sometimes she wants to adjust a tool's parameters so that project defaults apply.

Hooks, the commands Claude Code runs automatically on events, can return structured JSON for more control than exit codes give. Fields include:

- `decision`: approve, block, allow or deny.
- `reason`: an explanation shown to Claude.
- `continue`: for Stop hooks, which fire when Claude finishes responding, to force continuation.
- `updatedInput`: to modify tool parameters before execution.

To refuse an action with an explanation, her script returns a `decision` together with a `reason`. To apply project defaults, it returns `updatedInput`. The JSON goes to stdout, which is processed for JSON or added to context when the hook exits with code 0.